# Code review: an MCP client cache that polls on `ttlMs`

The TypeScript below caches `tools/list` results in a Model Context Protocol (MCP) client. It is reviewed against proposal SEP-2549 (created 2026-04-09, Final; later changes live in the current specification). `ttlMs` is the server's time-to-live hint in milliseconds, and `fetchTools` is the application's own helper that calls `tools/list`.

```typescript
let cached = await fetchTools();
setInterval(async () => { cached = await fetchTools(); }, cached.ttlMs);
```

**1. The timer misreads the TTL.** Clients SHOULD NOT use `ttlMs` as a polling interval for automatic background refetches. Check freshness when the list is needed and re-fetch only if it is stale. An implementation that polls anyway SHOULD add jitter and backoff, and this one has neither.

**2. No receipt time is stored.** The test is `now < t_received + ttlMs`, where `t_received` is the local time the response arrived. After expiry, re-fetch on next access.

**3. Zero and negative values are unhandled.** Servers MUST send a value >= 0. Zero means immediately stale, with a re-fetch allowed on every use, and a negative value SHOULD be ignored and treated as 0.

**4. Failures have no fallback.** When a re-fetch fails through network issues or server downtime, the client MAY serve the stale copy.

**5. There is no early exit.** A client MAY re-fetch before expiry when it has reason to believe the data changed, for example after an unexpected tool call error saying the method was not found or the parameters were invalid.

```typescript
async function getTools(force = false) {
  if (!force && cached && Date.now() < tReceived + Math.max(0, cached.ttlMs)) {
    return cached;
  }
  try {
    cached = await fetchTools();
    tReceived = Date.now();
  } catch (err) {
    if (!cached) throw err; // otherwise serve the stale copy
  }
  return cached;
}
```